# Joining a Meeting with Zoom Component View

Component View is the embeddable form of the Zoom Meeting SDK for Web, built around a client from `ZoomMtgEmbedded.createClient()`. The `zoom-meeting-sdk-web-component-view` skill, part of the partner-built Zoom plugin in anthropics/knowledge-work-plugins, divides the parameters of `client.join()` into those that are always needed and those that depend on the meeting.

Four parameters go into every call. The `signature` is a string holding the SDK JWT, which comes from the backend. The `sdkKey` string is the SDK Key, also called the Client ID. The `meetingNumber` can be passed as either a string or a number, and `userName` is the display name, a string.

Four authentication parameters, all strings, apply only under certain conditions. A meeting with a password set needs `password`, spelled entirely in lowercase. Starting as host calls for `zak`, the host's ZAK token. Registration calls for `tk`, the registrant token, and webinars call for `userEmail`.

The skill's React pattern shows where these values come from at run time. Its join function, wrapped in `useCallback`, first returns early if the client ref or the container ref is empty. It then fetches two of the required values, `signature` and `sdkKey`, from the backend, and awaits initialization before it joins:

```tsx
const { signature, sdkKey } = await fetchSignature(meetingNumber);

await clientRef.current.init({
  zoomAppRoot: containerRef.current,
  language: 'en-US',
  patchJsMedia: true,
  leaveOnPageUnload: true,
});

await clientRef.current.join({
  signature,
  sdkKey,
  meetingNumber,
  password,
  userName,
});
```

A successful join sets the `isJoined` state to true, and any error thrown along the way is caught and stored in an error state.